The page claude.ai/move-claude-science serves people who used the Claude Science desktop app before it closed. It is where you add your Claude Science app work to Claude, and it is also where you get answers about moving. On Team and Enterprise plans, an admin may need to allow this first.